# Military and Veteran Family Assistant: An Overview

Military and Veteran Family Assistant is a connector listed in the Claude marketplace. Its listing describes it as "An assistant to help military and veteran families find and access resources." Once the connector is added, Claude has a reviewed list of programs for these families to work from.

The programs cover much of ordinary family life. The connector can help with child care, with schools and special education, with jobs and training, with food and with programs for kids, and the listing adds "and more" to that set of topics. For a family, the help takes two forms. The connector points to a place to start, and it shows how to reach each program.

The connector was built in partnership with Blue Star Families, whose website is https://bluestarfam.org/.

Its coverage comes with a condition: the connector is currently in pilot. Its local resources are for the Hampton Roads region of Virginia. Alongside them, it includes programs that work from anywhere. A family in Hampton Roads therefore has both kinds of resources to draw on, the local ones and those that do not depend on location, while a family living elsewhere can look to the programs that work from any place.